**Vendor questionnaire: operating Claude on Claude Platform on AWS**

Claude Platform on AWS is the Anthropic-operated offering on AWS and is distinct from Amazon Bedrock. These answers cover operations features.

| Question | Answer | Elsewhere |
|---|---|---|
| Batch processing (Message Batches)? | GA | Claude API only |
| Model listing (Models API)? | GA | Claude API only |
| Data residency (`inference_geo`)? | GA | Claude API only |
| Managed Agents? | Beta | Beta on the Claude API and Bedrock |
| Self-hosted sandboxes? | Beta | Beta on the Claude API only |
| OpenTelemetry SDK spans? | Beta | Beta on the Claude API, Bedrock, Vertex AI, Foundry |
| OpenTelemetry API spans? | Beta | Beta on the Claude API only |

**Note on Managed Agents.** Bedrock's version uses a different SDK client and has fewer features. Google Cloud Vertex AI and Microsoft Foundry offer neither Managed Agents nor self-hosted sandboxes.

**Note on sandbox credentials.** Console environment keys do not work on Claude Platform on AWS. A self-hosted worker authenticates with IAM/SigV4, or with an AWS-Console API key plus `AnthropicSelfHostedEnvironmentAccess`.

**Note on sandbox limits.** A session on a self-hosted environment cannot attach memory stores here. The list endpoint `GET /v1/environments/{id}/work` is unsupported, while the remaining work endpoints are usable.

**Note on tracing.** SDK spans are emitted by the SDKs within the customer's application. API spans cover the Messages API and Managed Agents and go to configured destinations. On the Claude API a destination is added through the Admin API or the Console; on Claude Platform on AWS it is added through Amazon's gateway with SigV4 and IAM, or through the Console.